Unexpected API costs are the risk when a computer use agent loop (the cycle of Claude requesting desktop actions and the application returning results) has no upper bound. Normally the cycle ends at task completion, when Claude answers without asking for any tools. A second stopping condition covers the case where that moment never arrives. In Anthropic's Python SDK sample for `computer_toolset_20260801`, the function `sampling_loop` gets this safeguard from a parameter that defaults to 10:

```python
max_iterations: int = 10
```

The loop body then runs under `for _ in range(max_iterations)`.